**Q: Our devices are all on Claude Desktop 20.10192.0 and users can connect GitHub through their GitHub CLI login. Why would I still bother with an OAuth app?**

For the local GitHub connector in Claude Desktop on third-party inference, three cases call for registering an app and setting `clientId`:

1. **Limiting the token's access.** Without an app, Claude gets all the access that the user's GitHub CLI sign-in has, within the entry's `toolsets`, `readOnly` and `toolPolicy` settings.
2. **Approving or auditing Claude's access separately in GitHub.** Without an app, GitHub sees Claude's requests as requests from GitHub CLI.
3. **A GitHub Enterprise Server address with a port.** GitHub CLI can't sign in there.

If none of these applies, you can leave `clientId` out.